The daily spend limit for risk detection in self-hosted Claude Managed Agents is $2,000 USD. Risk detection runs checks that review agent sessions with Claude Haiku 5.5, and the checks stop when they reach this limit. The amount is measured at list prices. Besides the daily limit, an administrator can control spend by selecting fewer agents to review.